Every time Sofia's team adds a capability to their Python research assistant, someone edits the main conversation loop, and the loop has grown tangled. They want adding a fifth or tenth tool to be a small change.

For Claude API tool use, a routing function keeps the loop untouched. It receives the tool name and input from Claude's request, matches the name with `if`/`elif`, and calls the implementation with the input unpacked as keyword arguments:

```python
def run_tool(tool_name, tool_input):
    if tool_name == "get_current_datetime":
        return get_current_datetime(**tool_input)
    elif tool_name == "another_tool":
        return another_tool(**tool_input)
    # Add more tools as needed
```

`get_current_datetime` and `another_tool` are the team's own functions. A new tool gets a new branch in `run_tool`, while the core conversation logic that calls Claude, checks for tool requests and returns results stays as it is.